An insurance claims team summarizes thousands of accident reports by sending them to Claude as a single batch job. When the job finishes, a few reports have no summary because the request was refused, meaning the model declined to answer it. Their current fix is to rerun the entire job and hope the gaps close.

Claude Platform has a narrower pattern for this. The refused requests are found in the batch's results, so the team's code reads through those results and picks out each refused one. It then gathers just those requests into a second batch and sends that batch to another model. The reports that were already summarized don't need to go out again. Anthropic's worked example for this flow is called "Retrying refused batch requests", and it includes a sample along with its result.